# Choosing an activity type for marketplace and MCP directory questions

The Compliance API endpoint `GET /v1/compliance/activities` accepts an `activity_types[]` filter, which cannot be combined with `exclude_activity_types[]`. The right value depends on the question being asked.

**Was an organization marketplace removed?** Filter on `marketplace_deleted`. It records an admin's deletion, and `marketplace_id` tells which marketplace is gone.

**Which custom roles were allowed to manage a plugin marketplace?** Use `marketplace_manager_role_assigned` for the occasions when an admin let an RBAC (role-based access control) custom role manage an organization plugin marketplace. Add `marketplace_manager_role_unassigned` for the occasions when an admin ended that. Both hold `marketplace_id` and `role_id`.

**Did a marketplace gain or lose its GitHub push webhook?** An admin provisioning the webhook produces `marketplace_webhook_provisioned`, which can include `github_webhook_id`, the numeric ID that GitHub assigned and its hooks API returned. An admin removing the webhook produces `marketplace_webhook_deleted`. That removal is a different event from deleting the marketplace.

**Has the organization started or dropped a listing in the MCP (Model Context Protocol) directory?** A newly created draft listing appears as `mcp_directory_server_created`, and a deleted listing as `mcp_directory_server_deleted`. In both, `mcp_directory_server_id` identifies the listing.

**Was the listing published?** Creation doesn't answer this, because it concerns only a draft. Filter on `mcp_directory_server_published`, which is recorded when the organization publishes its approved listing. This activity gives `mcp_directory_server_id` and also the display name, in `mcp_directory_server_name`.